Three outcomes are defined today for a dynamic workflow run in Claude Managed Agents (beta). A workflow that finished yields `{"type": "completed"}`, which isn't a sign that the work passed. A run that the agent stopped, or whose session was archived, yields `{"type": "stopped"}` without saying which. A run that couldn't finish yields `{"type": "error", "error": {"type": ..., "message": ...}}`. Client code switches on `type` first and allows for new values. These objects are the variants of `result` on the `workflow_run.status_ended` event.